An MCP tool at Lucia's architecture firm renders floor plans and returns the files by reference rather than inline. Renders take long enough that the Claude Code CLI moves the call to the background, and her Python app needs the list of resulting files to show download buttons.

The list arrives on the Python Agent SDK's `TaskNotificationMessage`, the message that ends a background task. On a notification with status `"completed"` for a backgrounded MCP tool call, the CLI adds a `resource_links` key listing the files the tool returned by reference. It has the same entries and limits as the `resourceLinks` key on `UserMessage.tool_use_result`. Lucia reads it with `message.data.get("resource_links")`.

The key requires Python Agent SDK 0.2.150 or later and Claude Code v2.1.257 or later. The CLI bundled with that SDK version satisfies the Claude Code requirement.